**I've been putting off our Claude Enterprise rollout because I'm nervous about choosing the wrong default model and getting stuck with it. Are these spend choices locked in?**

They aren't. The default model, the effort caps (limits on the effort level a role can use) and the schedule on which you review spend are all adjustable, and you're expected to revise them as usage data arrives. Each change takes effect from the moment you make it and applies going forward. So pick a reasonable starting point, such as a mid-range default model and a monthly review, then see what the analytics dashboard shows. If the data points to a different default, a different effort cap or a different review frequency, change it then.